A solar farm operator has two internal tool services for its maintenance agent. The inverter tools use a name that the operator's own team manages and that resolves into `172.16.0.0/12`. The weather-station tools use a name managed by a contractor.

Self-hosted Claude Managed Agents allows a private Model Context Protocol (MCP) server in one of two ways. The hostname route fits when the name resolves into `10.0.0.0/8`, `172.16.0.0/12`, or `192.168.0.0/16` and the organization controls its DNS records, which describes the inverter tools. The IP address route fits when the server sits in another address range or someone else controls the DNS records, which describes the weather station. Before listing that address, the operator should check that it trusts its other allowed MCP servers, because they can redirect requests to a listed address.